**Code review question: a teammate listed both `"direct"` and `"code_execution_20260120"` on every tool. Approve or push back?**

Push back. The setting is valid: `["direct", "code_execution_20260120"]` in a tool's `allowed_callers` field means Claude may call the tool directly or from within code execution. For programmatic tool calling on the Claude API, though, the recommendation is to pick one value per tool, because a single value gives a supported model such as `claude-opus-5-6` clearer guidance on how best to use that tool.

Ask for a decision tool by tool. One that returns many rows to filter or aggregate, or that gets called in a loop, suits `["code_execution_20260120"]`. One that Claude should call in the traditional way gets `["direct"]`. The code route requires the code execution tool at version `code_execution_20260120` or later in the request.